A developer building a documentation-checking agent for a Python library wants it to read pages on a package site. They switch on the option that lets the sandbox reach package registries and expect the agent's page-fetching tool to gain the same reach.

It gains nothing from that switch. A cloud environment with `limited` networking in Claude Managed Agents (beta) has three networking settings. `allowed_hosts` opens the listed hosts to sandbox code for any request, except Go's module services. `allow_package_managers` opens the package manager hosts to sandbox code. `allow_mcp_servers` opens no host to sandbox code.

The last two settings add no hosts for web search and web fetch. For the documentation agent to read a site with `web_fetch`, the developer lists that site's host in `allowed_hosts`, keeping in mind that code in the sandbox can then reach the same host.